Claude Science, a beta product from Anthropic, was the subject of a Claude changelog entry dated December 2, 2026. The entry announced that access to Claude Science was rolling out inside Claude itself, both on the web and in the Claude desktop app. It also stated that access through the standalone Claude Science app would close.